Managed policy settings, a plugin's `hooks/hooks.json`, skill frontmatter, and subagent frontmatter are shareable places to define Claude Code hooks, in addition to the user, project, and local settings files. Managed policy settings are admin-controlled and apply across the organization. Hooks in `hooks/hooks.json` are bundled with a plugin and are active when that plugin is enabled. Skill frontmatter keeps the hooks in the skill file. Subagent frontmatter keeps them in the subagent file, and they apply while that subagent is running.